**Q: I've been doing backend work for years, and most of the slowdowns I chase start at the database. My understanding is that the code-review skill in Anthropic's Engineering plugin looks for missing indexes and N+1 queries. Correct?**

Correct, both appear in its performance dimension. The code-review skill in the Engineering plugin (repository anthropics/knowledge-work-plugins) lists N+1 queries and missing database indexes, and it also lists unbounded queries or loops. The remaining performance items go beyond the database: unnecessary memory allocations, algorithmic complexity such as O(n²) in hot paths, and resource leaks. That makes six items in total. The skill's tips add that context such as "This is a hot path" helps focus the review.